**Main features of the Claude Code GitHub plugin?**

Its listing in the Claude plugin marketplace names five key capabilities. The plugin can create and update issues and pull requests. It supports code review with AI assistance. It monitors GitHub Actions workflows, and it analyzes build failures. It also manages releases. Claude Code does this work through the official GitHub MCP server, which the plugin uses to connect to GitHub. You can start a review with a prompt such as "Review the latest PR on my project", and "Show me failed GitHub Actions runs" is the suggested way to see workflow runs that failed.